A freelance app developer reads that her coding assistant will soon stop asking before each action, and she wonders whether her own sessions will change without warning. Anthropic announced on August 7, 2026 what Claude Code users on Pro, Max, Ultra, and Team plans should expect as auto mode became the default. Auto mode is the permission mode in which a classifier reviews each tool call in place of a prompt. The outcome depended on her existing settings. Users who hadn't set a default permission mode would receive an in-product notice, and their new sessions would start in auto mode automatically. Users who had set a different default might see a one-time prompt asking whether they would like to switch their default to auto mode.